A game studio's tools programmer, Freya, found that a shared skill clears the asset cache whenever it loads. She wants that one command stopped, but the skill's instructions are useful and should still reach Claude.

A `PreSkillShellCommand` hook in Claude Code v2.1.332 or later does this. It runs before an injected command, a shell command executed while a skill or command loads, and it blocks in any of three ways: exiting 2, returning `permissionDecision: "deny"`, or returning top-level `decision: "block"`.

```json
{
  "decision": "block",
  "reason": "Cache clearing is disabled here"
}
```

The skill still loads. In place of the command's output, Claude reads `[not run: blocked by hook: <reason>]`, filled in with Freya's reason. The hook must be a `command`, `http`, or `mcp_tool` hook that isn't async, because an async hook can't block.